YAML list syntax is the wrong shape for declaring upstream servers to the proxy of an MCP tunnel on Claude Platform (research preview). The proxy reads them as a map from name to URL, and a list makes it exit with `cannot unmarshal !!seq into map[string]string`. Rewriting the `routes` setting as a map fixes it, as in this example with one route:

```yaml
routes:
  mcp: http://your-mcp-server:8080
```